**Ordering and uniqueness of marketplace plugin names**

Two entries in a Claude plugin marketplace may not share the same `name`, and the entries in `plugins[]` are expected to appear in alphabetical order by that field. The `validate-plugins` GitHub action in anthropics/claude-plugins-community checks both conditions. The ban on duplicates is invariant I2. The sorting rule is invariant I1, which the action reports at WARN level by default because it appears in the default value of `warn-invariants`.